**Q: Our team wants to connect Claude Code to our tools, but we only have time for one right now. Which should come first, and do I need to learn a config format?**

Wire up your issue tracker first. Among MCP connectors, which link Claude Code to outside tools, the tracker is the highest-leverage one. With it in place, Claude can read your tickets without you pasting them in.

You don't need to write the config by hand. Ask Claude, replacing the bracketed part with your tracker:

```
set up an MCP connector for [GitHub/Jira/Linear] in this repo
```

Claude writes the config for you. The file that holds the connection is `.mcp.json` at the project root.